`AnthropicRateLimitException`, `Anthropic5xxException` and `AnthropicApiException` are exception types in the Anthropic C# SDK for the Claude API. All three are declared in `Anthropic.Exceptions`, which contains further exception types beyond these. They are not in the root `Anthropic` namespace with `AnthropicClient`, so a file that refers to them by short name imports the exceptions namespace.

```csharp
using Anthropic;            // AnthropicClient
using Anthropic.Exceptions; // AnthropicApiException and others
```